**Q: Our eval team has a separate account. If they rerun production transcripts from Claude Mythos 5.2, does the model see the original reasoning?**

Only if their account is linked to the one that generated the transcripts. Claude Mythos 5.2 thinking blocks are tied to the account that produced them, and the API drops any that came from another account. A rerun from an unrelated account therefore loses those blocks.

To keep the reasoning intact, replay each stored conversation through the account that originally produced it, or through an account linked to that one. If the transcripts come from several accounts, apply that rule conversation by conversation.